**Auto** is a **Permission mode** in Claude's message box. In Auto, Claude can use a Google Calendar connector tool set to **Needs approval** without asking, unless an automated check flags the action as risky. That check can miss risky actions, and selecting **Skip all approvals** in Cowork removes it too. New conversations can start in Auto, so select **Manual** if you want to approve each calendar change. On Team and Enterprise plans, Claude can still ask before a change even in Auto.